A data scientist at an agricultural supplier plans to compare several Claude models on a crop-report summarizing task. Her company goes through Google Cloud, so she asks which models she can test there and whether later releases will turn up as well.

When Anthropic announced the general availability of Claude Models on Google Cloud (Anthropic managed) on October 22, 2026, four models were available on it: Claude Fable 5.1, Opus 5.5, Sonnet 5.5, and Haiku 5.5. This is the Google Cloud offering that Anthropic operates, reached with Google Cloud IAM credentials and billed through Google Cloud. Anthropic also said that new models ship on the offering as they launch. Her comparison can start from those four models, and the list should be read as the lineup on the announcement date, since later models join it at launch.